**Marking the drug under test as public or confidential**

A drug that appears by name in a public registry record is treated as public in the Clinical Trial Forecast skill from anthropics/life-sciences, and that is the normal situation. One condition changes it: a request from the person to keep the drug confidential, in which case `public` becomes false. The flag accompanies the drug's `name`, `developer`, `modality`, `stage` and `code`, the last being a sponsor code or the empty string "". All of these belong to the `asset` field of `project.json`.